The Claude Code ZDR documentation, at `https://code.claude.com/docs/en/zero-data-retention`, gives the full details of zero data retention (ZDR) for Claude Code on Claude Enterprise, including which features are disabled and how to request enablement. It is meant for Claude Enterprise organizations only. The Legacy ZDR arrangement for the Claude API, which covers Claude Code with a Commercial organization's pay-as-you-go API keys, is not described there.